In Claude Models on Google Cloud (Google managed), Claude models run as part of Google Cloud's Agent Platform, with Google as the operator. Rate limits for this offering are managed by Google Cloud, and Google Cloud bills the charges as Agent Platform usage. The setup has no Anthropic organization, which sets it apart from Claude Models on Google Cloud (Anthropic managed).